**Q: Gateway with Entra ID, Claude for Microsoft 365 add-in, Microsoft sign-in. Issuer and scope format?**

Microsoft sign-in lets the add-in reach your gateway with the work account signed in to Office, and it works only in Microsoft's commercial cloud. The gateway's issuer must be:

```text
https://login.microsoftonline.com/<tenant ID>/v2.0
```

If the gateway takes an access token, it also needs a scope for its own API. The scope can name that API in either of two ways. One is by a URI:

```text
api://example.com/.default
```

The other is by the client ID of the Entra app on the Connection page under Desktop 3P:

```text
<client ID>/.default
```

When you have the choice, have the gateway take an access token instead of an ID token.